`presence`, `temporality` and `experiencer` are the three assertion axes of Anthropic's clinical-note-extract skill (anthropics/healthcare repository). They record whether a finding is present, absent or possible; whether it is current, historical or hypothetical; and whether it concerns the patient, a family member or someone else. The extraction step assigns them per `references/assertion-classes.md` only for fields the schema marks `finding: true`, and sets only the axes that the clinical note moves off their default. For other fields they are omitted.